`claude_insights_report_renamed` and `claude_insights_report_unarchived` are two Smart Reports activity types in the Claude Compliance API feed (`GET /v1/compliance/activities`). The first means a Smart Report, an aggregate analysis of organization usage, was renamed. The second means an archived report was restored to the organization's default report list. Both actions are taken by an organization admin or by the delegate who ran the report, a member allowed to run reports on a limited scope.